**Is there an ACP counterpart to MCP's trace context documentation?**

*My project touches both the Model Context Protocol and the Agent Client Protocol, and I'd love to know whether the tracing story was written down on both sides.*

It was. SEP-414, the Model Context Protocol (MCP) proposal created on 2025-04-25 that documents OpenTelemetry trace context propagation, points to equivalent documentation changes in the Agent Client Protocol (ACP). They are in pull request agentclientprotocol/agent-client-protocol#297, at https://github.com/agentclientprotocol/agent-client-protocol/pull/297. On the MCP side, the documented convention is to carry `traceparent`, `tracestate` and `baggage` in the `_meta` field without a DNS prefix. For ACP's own wording, read that pull request.